**Reading the notices Anthropic sent to your organizations**

To see which compliance review notices Anthropic has sent, a developer needs a list scoped to the organizations their API key can reach. One visibility rule applies: if a notice's `case_ids` include even one case that the key can't read, that notice is left out of the results. The default order puts the most recent notice at the top. The call that produces this list is `GET /v1/compliance/review/notices`, named List Review Notices, part of the Claude API's beta Compliance API.